**Q: Is it fine to keep MCP task IDs in a variable in memory? They seem temporary anyway.**

No. A client that uses the MCP Tasks extension must store task IDs durably. The `taskId` that a server returns in a `CreateTaskResult` is a durable handle to long-running work, and it survives disconnects. If your client crashes or restarts, it can resume polling by calling `tasks/get` with the same ID.

That recovery works only if the client still has the ID. One held solely in memory disappears with the process, which leaves you without the handle that `tasks/get` needs to retrieve the status and final result. Save the ID somewhere that outlasts a restart, then read it back and continue polling until the task reaches a terminal status.